MethodSeal, a Claude marketplace plugin for pre-registering and hash-sealing a methodology, makes four claims about its scope and build in its listing. The listing says "Any model, any field", so it is presented as tied neither to one model nor to one discipline. It also says "Pure Python standard library, no network", which describes code written only with Python's standard library and making no use of the network.